Copying Claude's proposed fixes into a file by hand is avoidable on Claude Platform. Claude can be given a way to look at text files and alter them directly, whether the aim is to debug a program, repair it or improve a document that is not code at all. The feature for this is the text editor tool, a tool with a schema defined by Anthropic. A developer who wants actual edits, and not only suggestions, includes it in the Messages API request and runs the requested commands in their own environment.